A brand strategist for a cosmetics label is working in Claude, reviewing how AI assistants describe her products. She finds results from other engines but no text of answers that came from Claude itself, and she suspects that her setup is broken.

What she sees matches a stated limit of the AthenaHQ plugin for Claude. AthenaHQ is a platform for measuring and improving how brands appear across AI answer engines. For Claude-authenticated sessions, Claude-sourced answer text is excluded from returned results. The exclusion also extends to the prompt, source and finding records derived from those answers. Other supported engines remain available, so she can continue her analysis with them. When she summarizes the results for her team, she should note that Claude-sourced answer text and the records derived from it were not part of what the session returned.